A mistyped bucket name, the wrong project number or a region you no longer want can be corrected by starting the registration over. For customer-owned storage on Google Cloud in Enterprise Frontier Safeguards (beta), the procedure applies before any workspace uses the bucket: remove Anthropic's record of it, called the External Storage, and submit a fresh Admin API registration. The values you are replacing are the ones held in `provider_config`.